`open_telemetry` is the argument of the `Anthropic(...)` constructor that configures OpenTelemetry tracing in the Anthropic Python SDK. It accepts a dict or the value `False`. Dict keys include `tracer_provider` (a specific provider to use), `traces` (which holds `content_mode`) and `conversation_id`. Passing `False` turns spans off for that client.

```python
from anthropic import Anthropic

# provider: an OpenTelemetry TracerProvider
client = Anthropic(
    open_telemetry={"tracer_provider": provider, "traces": {"content_mode": "content"}}
)
quiet_client = Anthropic(open_telemetry=False)
```